**Repairing a hook that strands re-opened sessions**

To get on-demand runners starting again for sessions that users message after the runner has exited, edit the `spawn-runner` hook in your Claude Code self-hosted environment (public beta for Team and Enterprise). If it waits, make it exit right after submitting the workload, because the orchestrator's following hooks are delayed by a waiting one. Stop deriving names and dedup keys from the session ID, and derive them from the value that is new on each spawn request, `CLAUDE_RUNNER_ORDER_ID`:

```bash
name="runner-${CLAUDE_RUNNER_ORDER_ID}"
```